The Admin API in the Anthropic Python SDK grew across three releases. Version 1.16.0 (2026-10-20) added workspace rate-limit updates. Version 2.11.0 (2026-11-19) added Claude Code managed settings. Version 2.13.0 (2026-11-23) added External Storage, and that last addition went into the Admin API beta specifically.